**Scheduled deployments reach another platform**

Scheduled deployments, one of the features of Claude Managed Agents, became available on Claude Platform on AWS on October 14, 2026. From that date, developers who run Claude Managed Agents through Claude Platform on AWS could use scheduled deployments there. The announcement named Claude Platform on AWS specifically, which is listed as a separate channel from Claude in Amazon Bedrock.